**Skeptic here. What exactly did Anthropic run when it tested switching prompt cache duration mid-conversation? My agent uses tools and real replies.**

Your setup differs from the tested one. The test of October 21, 2026 ran on the Messages API with Claude Fable 5.1, Claude Opus 5.5, Claude Sonnet 5.5 and Claude Haiku 5.5. The requests had no tools and used adaptive thinking at `high` effort. A cache breakpoint sat on the system prompt, combined with either automatic caching or an explicit breakpoint on the last block.

The conversations were synthetic: about 5,000 or about 100,000 tokens of filler text, with fixed one-word assistant turns and no thinking blocks. All requests came from one Anthropic-internal organization on the Claude API. Tool definitions, tool results and long model replies were not part of it.